An onboarding specialist wants to build a reading list from everything in Confluence that carries one tag, whether it is a page, a post or an attached file. He knows only the tag's name.

Confluence calls these tags labels, and the confluence-api skill in Anthropic's claude-tag-plugins repository shows that content is looked up by the numeric label ID. He starts with `GET /api/v2/labels`, which lists all labels and takes a `prefix` param of `global`, `my` or `team`. With the ID he queries each content type:

```
GET /api/v2/labels/{id}/pages
GET /api/v2/labels/{id}/blogposts
GET /api/v2/labels/{id}/attachments
```

The opposite question, which labels one item has, is answered by that item's own `/labels` endpoint. `GET /api/v2/pages/{id}/labels` does this for a page, and blog posts, spaces and attachments have matching endpoints.